**Design note: an operations runbook for Claude Models on Google Cloud (Anthropic managed)**

This note describes the ownership entries a team should put in its runbook after adopting Claude Models on Google Cloud (Anthropic managed). The product is the Claude API operated by Anthropic and reached through a Google Cloud project, with Google Cloud handling access and billing.

**Subscription and billing.** Record https://console.cloud.google.com/marketplace as the place to manage both. The subscription begins there as well: someone with permission to purchase in Google Cloud Marketplace on the billing account finds the **Claude Models on Google Cloud (Anthropic managed)** listing and clicks **Subscribe**. Each project's usage is attributed to the subscription by the Marketplace service `anthropic-managed-claude.cloudpartnerservices.goog`, which is enabled on every project that calls the offering.

**Escalation paths.** The runbook needs two support contacts, because no single provider covers everything. List Google Cloud Support for account, access, and billing matters. List Anthropic Support for matters concerning Claude itself. Writing both down lets the person on call choose by topic.

**Model lifecycle.** An application shouldn't assume that the model it uses today will be offered indefinitely. When safer and more capable models arrive, Anthropic regularly retires older ones. Anthropic publishes all API deprecations on its Model deprecations page and gives recommended replacements alongside them. Add that page, https://platform.claude.com/docs/en/about-claude/model-deprecations, to the runbook. Keep an inventory of the model IDs your code sends, and assign someone to compare it with the published list so that a replacement can be planned.